**Switched to a different model, and the interleaved budget is suddenly too big**

*Our agent sends the `interleaved-thinking-2025-05-14` beta with one large, shared thinking budget. On another Claude model we now see the message below. Would raising `max_tokens` help?*

```text
`thinking.budget_tokens` should not exceed maximum possible tokens in the context window.
```

No, `max_tokens` isn't what this check compares against. With the interleaved thinking beta, which lets Claude think after tool results during extended thinking, the Claude API measures the budget against the model's context window. Your `budget_tokens` value is larger than that window, so the request fails with a 400 `invalid_request_error`.

Reduce `budget_tokens` to the context window size of the model you're calling, or anything smaller. A budget equal to the context window size is within this limit.